A pest-control quoting app runs its AI features on Claude Platform on AWS. Its developer plans to send each contractor a "your assistant is working normally" email whenever the contractor's record shows no limits from Anthropic.

That record is a user profile, the object an app creates for each end customer. It carries `enforcement_status` and `enforcement_actions`, which describe open restrictions and bans. On Claude Platform on AWS, these two fields are not a dependable report of enforcement actions. A profile there can show an open action. It can also look like this while a restriction or ban is open:

```json
{
  "enforcement_status": "unrestricted",
  "enforcement_actions": []
}
```

An email triggered by that response could reach a contractor whose requests Anthropic is refusing. The developer should drop the trigger, because on Claude Platform on AWS a clean-looking response doesn't establish that no action is open.